# Four Questions Before Adopting Claude's Files API

**We send the same product manual with every request. What changes?**

The manual is uploaded a single time to Anthropic's secure storage, which returns a unique `file_id`. From then on, Claude API requests cite the ID and the content is not uploaded again. The pattern is called create-once, use-many-times.

**We call Claude through a cloud provider. Is the feature offered there?**

The Files API has stable status on the Claude API itself, on Claude Platform on AWS, on Claude Models on Google Cloud (Anthropic managed), and on Microsoft Foundry (hosted on Anthropic).

**Part of our product runs on Managed Agents. How does a session get the manual?**

Managed Agents offers two mechanisms. You can mount the file in the session's sandbox, or you can refer to its `file_id` in a `user.message` event. This differs from the Messages API, where the ID sits in a content block of a request.

**How long does the uploaded manual stay stored?**

It is retained until you explicitly delete it or until it reaches its configured expiration. Finishing a request or a session is not one of those two conditions. The feature is marked as not eligible for zero data retention, abbreviated ZDR. When a new edition of the manual replaces the old one, the old file persists until one of those two events removes it.